**Is there a way to have Claude reach me on my phone when it needs input and I'm away from my desk?**

Yes. The Claude marketplace lists a plugin called /call Me that does this. When Claude needs you, it calls or texts your phone, and both iPhone and Android are supported. The exchange runs in both directions: whatever you say on the call or type in reply comes back into the Claude session, so your answer reaches the work in progress without a trip back to the keyboard.

There is one prerequisite. The /call Me plugin needs the /call-me app, so plan on having that app as well as the plugin itself.